A memory version that shows `"content": null` next to `"content_size_bytes": 28` and a filled-in `content_sha256` is the normal result of a plain list call on Amazon Bedrock. The sample response for the Claude API's beta List Memory Versions endpoint looks this way because its request names no view. For a deleted or redacted version, the digest and size would be `null` as well. The setting that hides only the text is `view=basic`, the default for list operations, and `view=full` returns the text with at most 20 versions per page.